Answering a live chat conversation, answering a support ticket and preparing a reply draft are tasks that one skill covers in the Shopify Customer Support by Chatway plugin for Claude. According to the plugin's listing, the skill can "Draft and send accurate customer replies using conversation history and your Chatway knowledge base." That skill is called `chatway-ai-reply-assistant`.